**`idle_timeout.timeout_seconds` on the Claude apps gateway ALB**

`idle_timeout.timeout_seconds` is the Application Load Balancer (ALB) attribute that controls the idle timeout. In the worked AWS example on ECS Fargate for Claude apps gateway, the private endpoint that carries Claude Code sessions to Claude models, it is set to `3600`. That value raises the timeout from 60 seconds to an hour and leaves a margin above the gateway's streaming keepalive. `$ALB_ARN` is the ARN of the internal load balancer:

```bash
aws elbv2 modify-load-balancer-attributes --load-balancer-arn "$ALB_ARN" \
  --attributes Key=idle_timeout.timeout_seconds,Value=3600
```